**Q: Is Cloudflare completely blind to my MCP tunnel, or is there a window where plaintext crosses its network?**

Neither. The transport for MCP tunnels on Claude Platform (research preview) runs on Cloudflare's network, and Cloudflare does receive connection metadata. What it cannot read are request and response payloads. Those travel inside inner TLS, which your proxy terminates with a certificate held only by you. There is no plaintext window either: Anthropic refuses to connect to a tunnel until a certificate authority (CA) certificate is registered, so payloads between Claude and your Model Context Protocol (MCP) servers are always encrypted while they cross Cloudflare's network.